A device profile with unfamiliar keys can break an outdated Claude Desktop install. On Linux, an older version may reject the profile over a single unknown key. On Windows, an older version rejects it when every key in it is unknown. A rejection also means that whatever was configured in Setup no longer applies. For this reason, the release notes for version 6.28899.2 (2026-11-19) asked administrators to bring every device up to date first, and only then add that release's new keys, `autoModeRules` and the Beta `sshHostSandboxUnavailable`, to a device profile.